**Annotated request fields: a Claude Opus 5.6 coding agent with visible updates**

The fragment below holds the Claude API fields that shape an agentic coding turn on Claude Opus 5.6. The response should be streamed, and the request must be sent with the `thinking-display-updates-2026-08-18` beta for the `display` value shown.

```json
{
  "model": "claude-opus-5-6",
  "max_tokens": 128000,
  "output_config": {"effort": "medium"},
  "thinking": {"type": "adaptive", "display": "updates"}
}
```

**`max_tokens`.** A limit of 128,000, a streamed response, and `medium` effort together form the recommended starting point for agentic coding on Claude Opus 5.6.

**`output_config.effort`.** Effort is the main control for how much the model thinks, and `medium` is its default. Treat the value as provisional. A given level doesn't produce the same amount of thinking on Claude Opus 5.6 as on Claude Opus 5.5, so a level tuned on the older model needs retesting. Try several levels on your own tasks, `low` among them, and compare quality, tokens, and cost per task.

**`thinking`.** Claude Opus 5.6 delivers longer progress updates in progress-update `thinking` blocks, which are empty by default. With `display` set to `"updates"`, each such block contains a summary of its update. The setting doesn't reveal the model's reasoning, which stays hidden.

**What the request can't do.** The `thinking` field is the first of two steps toward surfacing every update. The second step belongs to the client, which shows users the `text` blocks along with each `thinking` block that has text.